**Chat counts conversations, other surfaces count sessions**

In Claude Enterprise connector analytics (beta Get Connector Usage, `GET /v1/organizations/analytics/connectors`, `read:analytics` key), the unit depends on the surface. Claude Code, Cowork and each of Excel, Outlook, PowerPoint and Word use `distinct_session_connector_used_count`, found in `claude_code_metrics`, `cowork_metrics` and `office_metrics`. Claude.ai chat uses `distinct_conversation_connector_used_count` in `chat_metrics`. Chat and Cowork unified, where available, carries both, and either can be null in date-range mode:

```json
"chat_cowork_unified_metrics": {
  "chat": { "distinct_conversation_connector_used_count": 0 },
  "sessions": { "distinct_session_connector_used_count": 0 }
}
```